An editor testing a news-digest service notices whole sentences in its summaries that match the original articles, with no quotation marks. The service recently moved to Claude Fable 5.1.

When summarizing documents, Claude Fable 5.1 is more likely than Claude Fable 5 to reproduce passages without marking them as quotations. The remedy is one complete example of a correct response in the system prompt. It has three parts: the user's request, the response, and a sentence explaining why the response is correct.

For this digest, the request might ask how two papers covered a bridge closure. The response compares them in the assistant's own indirect speech and quotes only one short phrase, "entirely foreseeable." The explanation then names what went right:

```text
One short marked phrase from one source; every other claim is reworded.
```